# Briefing for staff: what looked different in Claude Desktop v18.57950.1

This briefing covers visible changes in the Claude Desktop release of 2026-12-08. The first two came from the General and Code notes, and the other three from the notes for third-party (3P) deployments.

**A warning before a restart.** When an update is overdue, the app restarts itself to install it. This version added a notification that appears one minute beforehand.

**A safer Discard in Code.** Choosing Discard while switching branches used to delete new files. After the update, those files went to the Trash.

**One page in Customize (3P).** Plugins, connectors and skills moved into one list, on a page named Plugins. Someone looking for a connector or a skill in Customize finds it there.

**A prompt to import earlier sessions (3P).** The import prompt started to show by default under two conditions: `claudeAiImport.enabled` is on, and Claude finds earlier sessions on the device. An administrator who doesn't want it can set `claudeAiImport.bannerBehavior` to `off`.

**A different default model (3P).** People who use a Claude API key or Console sign-in previously got the newest model by default. The default changed to match Claude Code in the terminal. Anyone who had already picked a model kept that choice, and a model list from an administrator was not affected.